While building a shared HTTP wrapper for his team's admin scripts, Kenji reaches the call that lists their organization's key configurations. He wonders whether the request takes a version marker and what value to put in it.

The Claude API's beta List External Keys endpoint, `GET /v1/organizations/external_keys`, accepts a header named `anthropic-version`. It is an optional string. Anthropic's example requests for this endpoint all send it with the value `2026-10-21`, whether they target the Claude API directly, Claude Platform on AWS, or Google Cloud (Anthropic managed).

Kenji follows those examples and has his wrapper add the header:

```bash
curl https://api.anthropic.com/v1/organizations/external_keys \
    -H 'anthropic-version: 2026-10-21' \
    -H "Authorization: Bearer $ANTHROPIC_API_KEY"
```

The version travels as a header, separate from the endpoint's two optional query parameters, `limit` and `page`, which control paging.